**I keep hitting my limit on free Claude, and I do a lot of web lookups. How can I stretch it?**

Web search and web fetch (retrieving a URL you provide) both count toward free usage limits, which reset every five hours. Three habits help:

- Before asking Claude to analyze a long article by URL, consider whether you need the full analysis or just key points.
- Turn web search off in conversations that don't require current information.
- Save web search for queries where up-to-date information is essential.

To turn it off, click the "+" button in the lower left corner of the chat window and click "Web search" so the checkmark disappears. The new Claude experience has no such toggle.